**Q: Where does `/deposition-prep` get my case theory, and what ends up in the outline?**

The deposition-prep skill in Anthropic's litigation-legal plugin tells Claude to load the case theory and key facts from the plugin's configuration file:

```
~/.claude/plugins/config/claude-for-legal/litigation-legal/CLAUDE.md
```

Claude is then directed to pull documents from the eDiscovery platform that were authored by the witness or that mention the witness. From those inputs, the skill has Claude build an outline with four kinds of content: background, key documents, topics tied to the case theory, and impeachment material for confronting the witness.